An engineering lead at a courier company is reviewing a plan to have a coding agent write the team's delivery-notification feature. Her concern is sequence and judgment. An agent could know that an API exists and still pick the wrong one, call things out of order, or repeat a known mistake.

Twilio Skills address that concern. They are included in the Twilio plugin for Claude Code, and the plugin's marketplace listing says they provide procedural knowledge for AI coding agents. Procedural knowledge here means know-how about carrying out a task, and the listing spells out three parts: "which APIs to use, in what order, and what to avoid." Those three parts line up with the lead's three worries about selection, ordering and pitfalls. Her team gets the skills through the plugin, listed at claude.com/marketplace/plugins/twilio-developer-kit, which also includes the Twilio docs MCP server.